**Cutting invented code details down even more**

A hallucination in a coding session is a statement about the code that the code doesn't support, such as describing a function argument that isn't there. Claude's latest models (the current range includes Claude 4.6 and later and Claude Haiku 4.5) make such errors less often and answer more accurately from the actual code. To reduce them further, instruct Claude to hold back every claim about code until it has investigated, "unless you are certain of the correct answer," and to give "grounded and hallucination-free answers." Those phrases come from Anthropic's sample prompt tagged `<investigate_before_answering>`.